Output from `cma-server check-gateway`, the self-hosted Claude Managed Agents command that tests an MCP gateway with valid and invalid agent tokens, lists every request on its own line along with the gateway's answer. After those lines, a passing run prints one that starts with `check-gateway: PASS` and exits with code `0`. A failing run explains what went wrong on a line starting with `check-gateway:` and exits with code `1`.